**A string comparison that never matches the stop reason**

Code that compares the stop reason directly with the string `"end_turn"` fails on the stream of a Claude Managed Agents session (beta, `anthropic-beta: managed-agents-2026-04-01`), because the value is nested one level down. A simple turn streams `session.status_running` first, then `agent.message` with the agent's text in `content` blocks, and finally this event:

```
event: session.status_idle
data: {"type":"session.status_idle","id":"sevt_...","stop_reason":{"type":"end_turn"},"processed_at":"..."}
```

The value to compare is the `type` field of the `stop_reason` object on `session.status_idle`.